**`toolUse.Input` inside a C# `Run` delegate**

`toolUse.Input` exposes the arguments Claude sent with a tool call, indexed by name. It is reached through the first parameter of `Run`, the delegate on a `BetaRunnableTool` that the Claude C# SDK's tool runner (beta) executes, written as `(toolUse, _) => { ... }`. Strings are read with `GetString()`, as in `toolUse.Input["location"].GetString()`, and numbers with `GetDouble()`. A text result leaves the delegate through `Task.FromResult<BetaToolResultBlockParamContent>`.

```csharp
Run = (toolUse, _) =>
{
    var a = toolUse.Input["a"].GetDouble();
    var b = toolUse.Input["b"].GetDouble();
    return Task.FromResult<BetaToolResultBlockParamContent>($"{a + b}");
},
```